Moving a file-editing application from a Claude 4.6 model to a newer one, such as `claude-opus-4-7`, changes its token accounting. The extra input needed for the editing tool rises from 745 tokens to 974 tokens, counted in addition to the base tokens of the request. The higher number holds for Claude 4.7 and all later models, and Claude Mythos Preview falls in the same group. The tool in question is the text editor tool in version `text_editor_20250728`, which Claude uses through the Messages API to view and modify text files.